A single configuration file at a cinema-scheduling company lists eight settings for a planned Claude assistant, and the Java developer has to decide which ones stay fixed and which are supplied per run.

Claude Managed Agents divides them between two objects. The agent is the persistent definition, and a session is a run that refers to it. In the minimal Java example, `AgentCreateParams` receives the name, the model (`claude-opus-5-6`), the system prompt and the toolset. `SessionCreateParams` receives the other four: the agent reference, the environment ID, the async tools setting and the title.

The agent must exist before any session, so `client.beta().agents().create(...)` belongs in setup and `client.beta().sessions().create(...)` in the per-run code. A session can override model, system or tools for itself alone, using the `agent_with_overrides` form of `agent`.